**The `models` field on a `mantle` upstream**

`models` is a required field on a Claude apps gateway `mantle` upstream (Claude Code v2.1.283 or later on every replica). It lists the models your AWS account has been granted on Amazon Bedrock's Mantle endpoint, written as clients send them, such as `claude-haiku-4-5`. Only listed models go to Mantle. Anything else skips to the next upstream, here a `bedrock` one:

```yaml
upstreams:
  - provider: mantle
    region: us-east-1
    models: [claude-opus-4-7, claude-haiku-4-5]   # required
    auth: {}                           # AWS default credential chain
  - provider: bedrock
    region: us-east-1
    auth: {}
```